# FAQ: credentials and editor tools in Claude Code 2.1.353

These answers describe changes released in Claude Code 2.1.353 on December 18, 2026. The first two topics are specific to VS Code.

**I signed in to VS Code with "Anthropic Console". Why was no API key created?**
That sign-in was changed so that it no longer creates an API key on most setups.

**How do I get a key from the VS Code sign-in?**
Pick "Anthropic Console (API key)" instead.

**Can Claude see my open tabs and recent terminal commands in VS Code with telemetry off?**
Yes. The release changed Claude's tool for listing open tabs and its tool for reading recent terminal commands so that both also work with telemetry off.

**Do both tools work on Bedrock, Vertex and Foundry?**
The release extended only the first one, the tool that lists open tabs, to those three platforms.

**My proxy returns 401 since the update. What changed?**
Check whether you use `ANTHROPIC_AUTH_TOKEN` together with a custom `ANTHROPIC_BASE_URL`. On such requests, the `x-api-key` header is set only by `ANTHROPIC_API_KEY`, by `apiKeyHelper` or by a custom header.

**What is the fix for the 401?**
Set one of those three. For example:

```bash
export ANTHROPIC_API_KEY=<your key>
```